**Q: Flipping switches is fine, but I want to understand the code. If I read only one thing in the Agent SDK workshop's guided demo, what should it be?**

Read the `build_options()` function in `agent.py`. In `01-guided-demo` of Anthropic's `anthropics/agent-sdk-workshop` repository, `agent.py` is the Python entry point for the company-briefing agent, and `build_options()` is the core lesson of the demo. It is there to be read, not edited. Your changes all go in `config.py`, which holds the three switches `ENABLE_TOOLS`, `ENABLE_SUBAGENTS` and `ENABLE_MEMORY`. For more code afterward, peek at `tools.py` in Stage 1, `subagents.py` in Stage 2 and `memory.py` in Stage 3.